**What goes into the `anthropic-beta` header when reading a memory**

Three sources feed the `anthropic-beta` header when the Anthropic Terraform provider reads a memory (a text document in a memory store). The value `agent-memory-2026-07-22` is always included. The provider's own `betas` contribute their values as well. Any further values come from a list of strings set on the data source itself, which is the optional `betas` argument of `anthropic_beta_memory`.

```
agent-memory-2026-07-22
```